**Q: I heard Cowork doesn't fetch server-managed settings. Does that mean people can add any marketplace they like from Cowork, whatever we've blocked in the admin console?**

No. Claude Code doesn't fetch server-managed settings in a Cowork session, but claude.ai applies the marketplace lists itself. It checks the admin console's `strictKnownMarketplaces` and `blockedMarketplaces` lists when anyone adds a marketplace from a git repository on claude.ai or from Cowork's **Customize** or **Plugins** page.

This check holds wherever the Cowork session in the Claude Desktop app runs: on the user's machine, in a full VM sandbox, or as a remote session on an Anthropic-managed VM. Keep those two lists in the admin console, and they govern such additions in all three cases.